`GET /projects/{p}/datasets/{d}/tables/{t}` is the BigQuery REST API call for one table's full metadata, with `{p}`, `{d}` and `{t}` standing for project, dataset and table. According to the bigquery-api skill's endpoint reference in anthropics/claude-tag-plugins, the response includes these fields:

```
schema, numRows, numBytes, timePartitioning, rangePartitioning,
clustering, type, view.query, materializedView.query,
externalDataConfiguration
```

Passing the `selectedFields` parameter trims the response.